**Protecting important paths in a Claude Approvals policy**

For paths that matter, write a rule in `.claude/approvals.yml` that asks for a person's approval and reads no classifier at all. The reason is that a pull request's author controls part of what a model sees. A classifier, which answers a question such as how risky a change is, reads the author's text during its run, and that text can attempt to push the answer one way. This caution applies to classifier runs in Claude Approvals, in public beta on Team and Enterprise plans.